**Optional headers of Add Workspace To Service Account**

Add Workspace To Service Account, the beta Claude API method at `POST /v1/organizations/service_accounts/{service_account_id}/workspaces`, accepts two optional headers. `anthropic-version` is a string, and `anthropic-beta` is an array of `AnthropicBeta` values. A curl request can set the first like this:

```bash
-H 'anthropic-version: 2026-10-21'
```

These optional headers are separate from authentication, which requires an OAuth access token with the `org:admin` scope.